**`rfq-to-quote`** is a skill in Claude for Manufacturing, an Anthropic plugin published in the GitHub repository anthropics/claude-plugins-official. The plugin designates it Chain 1, the workflow that carries a request for quote (RFQ) from arrival to a drafted quote. Three member skills do most of the work: `customer-inquiry-intake`, `data-consolidate` and `quote-build`. The design step, which falls between `data-consolidate` and `quote-build`, is not handed to a member; `rfq-to-quote` runs it directly. The plugin's README describes the project as a reference implementation that is not actively maintained.